**Webhook trigger or scheduled fetch for routing tickets with Claude: what actually decides it?**

The APIs that your support ticketing system provides decide it, so look at those first. The webhook option, called push-based, relies on the ticketing system sending webhook events to your routing service. The scheduled option, called pull-based, relies on your code pulling the latest tickets from that system. Each has tradeoffs as well. Push is more web-scalable but needs a public endpoint. Pull is easier to implement, though it might make unnecessary calls at a high frequency or be overly slow at a low one. In both cases, you wrap the Claude routing script in a service.